A lab technician downloaded a public dataset for her group's reanalysis and suspects the file is damaged: some entries seem blank or absurdly large. She wants to count the bad entries and clean them before a model sees them.

The scvi-tools troubleshooting guide in Anthropic's bio-research plugin attributes NaN (not a number) or Inf (infinite) values to missing values or corrupted data. Its procedure counts NaN, Inf and negative entries, replaces NaN and Inf with 0, clips negatives so every value is non-negative, and stores the result back in `adata.X` as a CSR sparse matrix with scipy's `csr_matrix`:

```python
import numpy as np
from scipy.sparse import csr_matrix

X = adata.X.toarray() if hasattr(adata.X, 'toarray') else adata.X
print(f"NaN count: {np.isnan(X).sum()}")
print(f"Inf count: {np.isinf(X).sum()}")
print(f"Negative count: {(X < 0).sum()}")

X = np.nan_to_num(X, nan=0, posinf=0, neginf=0)
X = np.clip(X, 0, None)  # Ensure non-negative
adata.X = csr_matrix(X)
```